How a file without an expiry is reported depends on whether the Claude Files API request carries a beta header. With `files-api-2025-04-14` attached, the expiry field is returned only for files that have one set. Without the header, which is how `client.Files` is meant to be used in the Anthropic C# SDK 12.41.0 or later, such a file shows `null` in the `ExpiresAt` property of its `FileMetadata`.

```csharp
// meta comes from client.Files.Upload, with no ExpiresInSeconds and no beta header
bool hasExpiry = meta.ExpiresAt != null; // false
```